Developers have different preferences, and one task may need AI capabilities that another does not. JetBrains answers this by offering multiple agents behind a consistent interface in its IDEs. The company's philosophy, as Anthropic's case study describes it, is to give developers choice and best-in-class tools by drawing on the best innovations, built either in-house or with Anthropic. One integration that fits this multi-agent approach is Claude Agent.